**Q: The letter we received demands all our sales, though only one channel used the mark. Does that kind of overreach help us at all?**

According to the cease-desist skill in the ip-legal plugin of Anthropic's claude-for-legal repository, it can. When triaging an incoming cease-and-desist, Claude is told to ask whether the sender is demanding more than the conduct warrants. Your situation matches one of the skill's own examples: wanting all sales when only one channel touched the right. Its other example is demanding transfer of the mark when registration would at most cover re-labeling.

The skill says such overbroad demands weaken the sender's leverage and strengthen a §43(a)(1)(B) or unclean-hands counter. It presents this as part of a structured read for counsel, not a legal opinion.